# How to use Google Workspace groups with the Claude apps gateway

Google's id_token, the signed token that describes a user after an OpenID Connect sign-in, has no groups claim. The Claude apps gateway works around this with the `oidc.google_groups` block in `gateway.yaml`, which looks up the signed-in user's groups through the Google Workspace Admin SDK Directory API.

1. Prepare a service-account key file with domain-wide delegation on the scope `https://www.googleapis.com/auth/admin.directory.group.readonly`, and point `service_account_json_path` at it.
2. Set `admin_email` to a Workspace administrator for the service account to impersonate. The Directory API requires a real admin subject.
3. Write groups as email addresses. A user's group emails become their groups claim, so both `allowed_groups` and `managed.policies.match.groups` match on those addresses.
4. Add `access_type: offline`, the parameter for Google refresh tokens, under `extra_auth_params`.

```yaml
oidc:
  google_groups:
    service_account_json_path: /etc/gateway/google-sa.json
    admin_email: admin@example.com
  allowed_groups:
    - engineering@example.com
  extra_auth_params:
    access_type: offline
```

Entries in `extra_auth_params` are appended verbatim to the authorization request as query parameters. They cannot replace what the gateway manages itself: `state`, `nonce`, `redirect_uri`, PKCE, `scope`, `response_type`, `response_mode`, and `client_id`.

Scopes therefore have their own field, `oidc.scopes`, which replaces the whole default list of `[openid, profile, email, offline_access]`. It exists for identity providers that reject unrecognized scopes or need a custom scope to emit groups or email, and any replacement list must contain `openid`. Removing `offline_access` disables refresh tokens, which sends developers back through the browser login every `session.ttl_hours`.